Marcus inherited a folder of admin scripts when he joined a media company's infrastructure team. One script calls the Admin API path `/v1/organizations/tunnels`, it still works, and he is about to copy it as the basis for a new provisioning job.

He should build the new job on the Claude API's Tunnels API instead. The Tunnels API supersedes the Admin API endpoints at `/v1/organizations/tunnels`. Those older endpoints remain available during a migration window, which explains why the inherited script still runs, but they are the paths being replaced.

For the new job, Marcus creates MCP (Model Context Protocol) tunnels with `POST /v1/tunnels` and sends the required header `anthropic-beta: mcp-tunnels-2026-06-22`. He can move the older script over while both sets of endpoints are available. The Tunnels API is itself in research preview and may change without a deprecation period.